Porting a crossword-clue generator from Python to Go, Callum typed the call he remembered and found that the Go client names it differently. Each Anthropic SDK has its own method for sending a request to the Messages API, the endpoint that takes messages and returns Claude's reply:

| Language | Call |
|---|---|
| Python | `client.messages.create(...)` |
| TypeScript | `await client.messages.create({...})` |
| C# | `await client.Messages.Create(new MessageCreateParams {...})` |
| Go | `client.Messages.New(context.Background(), anthropic.MessageNewParams{...})` |

Go differs most: the method is `New`, a context comes first, and the parameters are an `anthropic.MessageNewParams` value. The TypeScript and C# calls are awaited. Callum's ported request becomes:

```go
message, err := client.Messages.New(context.Background(), anthropic.MessageNewParams{
	Model:     anthropic.ModelClaudeOpus5_6,
	MaxTokens: 1000,
	Messages: []anthropic.MessageParam{
		anthropic.NewUserMessage(anthropic.NewTextBlock("Write a crossword clue for LANTERN.")),
	},
})
```